**Claude Code 2.0.31**

Claude Code 2.0.31 listed one change each for Windows, Vertex and VS Code. On Windows, the native installation switched its mode-switching shortcut from alt+m to shift+tab. On Vertex, Web Search became available for supported models. For VS Code, the notes listed the `respectGitIgnore` configuration, which defaults to true and concerns including .gitignored files in file searches.